**Q: I've got a subagent set up just how I like it. Can my Claude Code sessions simply start as that subagent?**

Yes, through the `agent` setting. It makes Claude Code start sessions as a named subagent, and the session takes on three things from that subagent: its prompt, its tools, and its model.

`agent` is accepted in any settings file. You can put it in user settings at `~/.claude/settings.json`, project settings at `.claude/settings.json`, or local settings at `.claude/settings.local.json`. An organization can also set it in the managed settings it deploys. Since the model and tools come along with the prompt, review all three in the subagent before making it your starting point.